A manager-of-managers design, where a top agent delegates to team leads that delegate again, cannot be configured in Claude Managed Agents (beta). Putting a team lead that has its own `multiagent` field on the top agent's roster makes the create or update fail. This happens whichever of the two `multiagent` types the team lead uses, and also when its workflows are disabled. Only the session's coordinator is allowed to delegate, so the attempt is refused with the validation error for depth greater than 1.